Claude's computer use and browser use tools consume tokens through their results as well as their definitions. Screenshot and zoom images returned in tool results are billed as image input for both tools. Computer use also spends tokens on tool execution results returned to Claude. Browser use spends them on text results such as accessibility trees, page text, and console or network entries.